A project director at a market research agency keeps missing delivery dates because the final write-up after each round of interviews takes her team so long. She wants evidence that an AI tool would shorten that step. Anthropic's case study on Quillit, the Civicom product that uses Claude for qualitative research, reports that Quillit reduced report writing time for its clients by up to 80%. One passage of the case study puts the reduction at over 80%. It calls these time savings the most dramatic benefit since Quillit integrated Claude. One client quoted there said, "Creating the AI reports was so easy."